Row after row of a toy retailer's test report says "wrong" even though both columns appear to read `Order Tracking`. The expected labels came from an export that left a trailing space on each one, and the developer is now considering a fuzzy similarity score.

Anthropic's ticket routing evaluation for the Claude API does something simpler. It trims whitespace from both labels and then requires an exact string match. `actual_intent` is the known category passed in from the test case, and `intent` is the label extracted from the `claude-haiku-5-5` reply. In Python:

```python
correct = actual_intent.strip() == intent.strip()
```

The trailing space no longer matters, but any other difference does: `order tracking` in lowercase does not equal `Order Tracking`. Test labels therefore need the same spelling as the valid intents in the prompt. The argument is named `actualIntent` in TypeScript, C#, Go and Java, and `$actualIntent` in PHP.